A retired schoolteacher keeps getting emails that claim to come from her bank, and she once landed on an online shop that turned out to be a copy of a real one. She already uses Claude and wonders whether anything she can add to it is meant for this kind of worry, without paying for it.

The Bitdefender connector is aimed at that problem. It is listed in the Claude marketplace on claude.com, where its listing describes it as a collection of free tools that help users avoid malware, phishing attempts and counterfeit websites. Suspicious emails and fake shops like the ones she met fall under the second and third of those threats.

To get it, she opens https://claude.com/marketplace/plugins/bitdefender and selects "Add to Claude", which opens in a new tab.